**Can I treat the `controls` array as a full inventory?**

*We want a nightly script to record where our organization's security controls stand. If I save what the Compliance API Security posture endpoint returns, have I captured every control we have, as of that night?*

You capture the state at that moment, but the list isn't complete. The endpoint evaluates the controls when your request arrives and returns one entry per control, so a call at 02:00 describes the organization at 02:00. The response's `evaluated_at` field records that time. Coverage is narrower than you're assuming: the entries span most of the organization's security controls, not all of them. Label the saved file accordingly, and don't conclude that a control doesn't exist just because no entry mentions it.